**Can someone show me a curl command to promote a workspace member to admin?**

*I have the workspace ID, the user ID and an API key. I'm not sure how the key gets sent.*

Use the Claude API's Update Workspace Member endpoint, and pass the API key as a bearer token in the `Authorization` header. With `WORKSPACE_ID`, `USER_ID` and `ANTHROPIC_API_KEY` set as shell variables, run:

```bash
curl https://api.anthropic.com/v1/organizations/workspaces/$WORKSPACE_ID/members/$USER_ID \
    -H 'Content-Type: application/json' \
    -H 'anthropic-version: 2026-10-21' \
    -H "Authorization: Bearer $ANTHROPIC_API_KEY" \
    -d '{
          "workspace_role": "workspace_admin"
        }'
```

The two IDs go in the path, and the JSON body sets `workspace_role` to `"workspace_admin"`. A 200 response returns a `WorkspaceMember` object for that user and workspace.